`get_final_message()`, called on the stream object in the Python SDK, supplies the accumulated message that a streaming client saves as the assistant turn. This matters with threshold compaction, the beta Claude Messages API feature that summarizes older context, because the `compaction` block holding the summary has to be sent back on later requests. Appending `message.content` stores that block along with the reply.

```python
with client.beta.messages.stream(
    betas=["compact-2026-01-12"],
    model="claude-opus-5-6",
    max_tokens=16000,
    messages=messages,
    context_management={"edits": [{"type": "compact_20260112"}]},
) as stream:
    for event in stream:
        pass  # handle events here
    message = stream.get_final_message()
    messages.append({"role": "assistant", "content": message.content})
```